**I need names. Which colleagues are behind the spend labeled `anthropic:unknown...` in our chat and session tags?**

Send a second request to the Usage and Cost Analytics API, which is in beta (header `analytics-usage-cost-2026-08-24`). Make two changes to the report that showed the row. First, filter by the text that the row shows as its `tags.claude_apps` value, the field that holds chat and session tags. Second, group by `actor` in place of the tag. The result tells you who to ask for the right value. That text shows up when a member's Claude app sends a value matching none of the tag's values, so those members are the people who can tell you what the value should have been.